**Code review: a proposed `.claude/settings.json` for Claude Code**

The pull request adds this project settings file:

```json
{
  "dialogExpiry": "15m",
  "emojiCompletionEnabled": false,
  "fileSuggestion": {
    "type": "command",
    "command": "~/.claude/file-suggestion.sh"
  },
  "footerLinksRegexes": [
    {
      "type": "regex",
      "pattern": "PROJ-\\d+",
      "url": "https://issues.example.com/browse/{key}"
    }
  ]
}
```

**`dialogExpiry`: change requested.** This key sets the deadline for dialogs that Claude Code forwards to a remote client and needs v2.1.224 or later. `"15m"` isn't one of its values, which are `"60s"`, `"5m"` (the default), `"10m"` and `"never"`, the last of which disables the deadline. Its scope is also user or managed settings, so move it out of the project file. Someone who needs a different deadline for one session can set `CLAUDE_CODE_USER_DIALOG_TIMEOUT_MS`, which takes precedence over the key.

**`emojiCompletionEnabled`: approved.** The Boolean is allowed in any settings file. With `false`, Claude Code stops suggesting emoji after `:` and stops replacing completed shortcodes like `:heart:`. Both are on under the default of `true`.

**`fileSuggestion`: approved with a note.** Project settings can hold this key, which supplies `@` path autocomplete from a command. Under the status line and file suggestion gates, though, Claude Code disables the command or runs only a managed value, and this entry is skipped with no warning.

**`footerLinksRegexes`: change requested.** These entries create clickable footer badges, and none render while the key is unset. The `{key}` placeholder must be filled from a named capture group in `pattern`, and this pattern has none. Write `"\\b(?<key>PROJ-\\d+)\\b"` instead. Omitting `label` is fine because that field is optional. Like `dialogExpiry`, the key is scoped to user or managed settings and should move there.